Recent Developments and Strategic Direction are the fourth and fifth parts of the framework in `/competitive-analysis`, a slash command from the research-agent demo in Anthropic's anthropics/claude-agent-sdk-demos repository. Recent Developments covers product launches in the last 12 months, partnerships and acquisitions, leadership changes, and funding rounds. Strategic Direction covers three topics: the publicly stated roadmap, analyst predictions, and growth trajectory.